# Code Review: Moving an Agent's Requests into a Message Batch

**Change under review.** The pull request reuses the request builder from our synchronous Messages API agent to submit a nightly evaluation through the Message Batches API, Claude Platform's asynchronous bulk-processing feature. The builder currently sets `fallbacks` and `server_timeout_minutes`, declares the `wait_20261101` tool, and adds `status` to some `tool_result` blocks.

**Blocking: `fallbacks`.** This parameter configures server-side fallback, which does not apply to batches, and including it returns a validation error. Please drop it. Refused batch requests will need a retry path that does not rely on this parameter.

**Blocking: `server_timeout_minutes`.** Server timeout is a beta feature that batch requests don't accept. Every batch request uses the default server timeout, and sending the parameter produces a validation error.

**Blocking: async tools.** Both the `wait_20261101` tool and the `status` field on `tool_result` blocks belong to async tools, which are unavailable in batch requests. Either one is enough to cause a validation error, so remove both.

**Approved: server tools.** There is no need to strip web search or code execution. Tool use works in batches with all server tools, the others being web fetch, MCP connectors, advisor, and tool search. Vision, system messages, multi-turn conversations and extended thinking are also fine, as are Resumable Messages (beta, for continuing a long response in a later request) and most beta features.

**Suggestion: merge the two batches.** The code separates vision test cases from tool-use test cases. That split is unnecessary, because requests are processed independently and a single batch may mix request types.